**Before I set Claude Code loose on a big refactor, how do I pin down what the job actually covers?**

Use plan mode. In Claude Code, plan mode is the feature for scoping work, which makes it the one to reach for when you need to define the boundaries of something like a large refactor. It is one of several ways to steer a long session. The others include directing compaction so that summaries retain what matters, using the rewind menu to correct course, and deciding between hands-on steering and autonomous goal and loop runs. Claude Academy's course Claude Code in Action teaches plan mode under the topic of steering the work.